**Q: I run my mod's command from a shell script with `claude -p "/standup"`. Can the command control the exit status my script sees?**

Yes. In a Claude Code mod, return an `exitCode` field from the `command.run` hook that handles the command. Its value is an integer from 0 to 255:

```javascript
on('command.run', { command: 'standup' }, async ($, e) => {
  return { text: 'Nothing changed today', exitCode: 1 }
})
```

Two requirements apply to such a non-interactive run. The command has to be the whole prompt, as it is in `claude -p "/standup"`, and the hook has to return without calling `next`. There is also one exception to check in your script: when you pass `--output-format stream-json`, Claude Code ignores the `exitCode` field.